**`display: "updates"` plus a beta header, and what the client must render**

Under adaptive thinking on Claude Sonnet 5.5, `display: "updates"` in `thinking` puts summary text into the `thinking` blocks that hold the model's between-tool notes. The field is `display_` in Ruby and `Display` in C# and Go. It needs this beta header:

```text
anthropic-beta: thinking-display-updates-2026-08-18
```

The client then renders every `thinking` block that has text along with the `text` blocks, so a chat interface or other real-time product doesn't look silent during a long agentic turn.